# Building a Custom Tool Loop in Four Passes (Claude Managed Agents, Python SDK)

This tutorial assembles a streaming loop for custom tools, which are tools that your client executes for a Claude Managed Agents session. Use `anthropic` 2.19.0 or later, the first version with permission policies on custom tools.

**Pass 1: sequence.** Open the stream, send the `user.message` while it is live, and only then iterate.

**Pass 2: dispatch.** An outer `match` selects on `event.type`.

**Pass 3: permission.** Inside the custom tool case, a second `match` reads `event.evaluated_permission` before anything runs. `"allow"` runs immediately, and `"ask"` runs only after approval. A denied call must never run. It gets no case, because the server supplies its answer.

**Pass 4: exit.** A guard on the idle case ignores `requires_action`, the stop reason for a session that is waiting on you.

```python
def run_and_reply(event):
    client.beta.sessions.events.send(session.id, events=[{
        "type": "user.custom_tool_result",
        "custom_tool_use_id": event.id,
        "content": [{"type": "text", "text": call_tool(event.name, event.input)}],
    }])

with client.beta.sessions.events.stream(session.id) as stream:
    client.beta.sessions.events.send(session.id, events=[
        {"type": "user.message", "content": [{"type": "text", "text": "Run the tests."}]},
    ])
    for event in stream:
        match event.type:
            case "agent.custom_tool_use":
                match event.evaluated_permission:
                    case "allow":
                        run_and_reply(event)
                    case "ask":
                        approved = approved_by_user(event.name, event.input)
                        client.beta.sessions.events.send(session.id, events=[{
                            "type": "user.tool_confirmation",
                            "tool_use_id": event.id,
                            "result": "allow" if approved else "deny",
                        }])
                        if approved:
                            run_and_reply(event)
            case "session.status_idle" if event.stop_reason.type != "requires_action":
                break
```

You supply `call_tool` and `approved_by_user`. The confirmation goes out whether the answer is yes or no, while the tool call sits behind `if approved:`.

The finished loop has limits. It does not survive dropped streams or restarts, and it stops on a tool error or a failed send. If an interrupt closes a call before the tool starts, such as during approval, the tool still runs.